The tool list of the Xero plugin for Claude contains five accounting and reference-data tools:

```
get_chart_of_accounts
get_bank_account_transactions
get_tracking_categories
get_contacts
get_1099_report_summary
```

They appear on the plugin's Claude marketplace listing alongside tools for financial summaries, invoices, bills and organisations, and they make up five of the 20 tools listed there.